A business's presence in ChatGPT, Gemini, Grok, Google AI Overviews, and Google AI Mode is a matter of AI search visibility, while its presence in Google Maps and Apple Maps belongs to local search. Five AI search platforms and two map platforms make seven in all, and these seven are the platforms supported by the Local Falcon plugin for Claude.